**Failure modes in the cold-start-interview skill**

The cold-start-interview skill in product-legal, the Product Counsel Plugin in Anthropic's claude-for-legal repository, learns a company's risk calibration from its past launch reviews. It names three failure modes for Claude to avoid. The first is inventing a review framework the team doesn't use. The second is mistaking "we've never blocked this" for "this is fine." The third is reading PRDs, the documents that describe what a feature does, instead of the launch review docs written by lawyers.